**`Blocked by policy` in Claude Desktop SSH sessions**

`Blocked by policy` is a message that Claude Desktop can show when an SSH session fails. It goes to your organization's administrator, and so does any message about your organization's settings. Send the administrator the message together with a link to the "SSH for administrators" page. Separately, if your organization runs Desktop on a third-party provider such as Amazon Bedrock, some causes of SSH failures and some fix steps differ, so also consult the third-party SSH guide.